**The thinking block's signature starts out blank**

*My stream logger shows `"signature": ""` when Claude's thinking block opens. Where does the real one come from?*

It arrives late in the block. With summarized thinking on the Claude Messages API, `content_block_start` contains `{"type": "thinking", "thinking": "", "signature": ""}`, so both fields begin empty. The summary then streams in `thinking_delta` events. After those comes a `signature_delta`, carrying the signature that the API uses to verify the block's integrity, and then `content_block_stop`:

```sse
event: content_block_delta
data: {"type": "content_block_delta", "index": 0, "delta": {"type": "signature_delta", "signature": "EqQBCgIYAhIM1gbcDa9GJwZA2b3hGgxBdjrkzLoky3dl1pkiMOYds..."}}

event: content_block_stop
data: {"type": "content_block_stop", "index": 0}
```

In this `claude-opus-5-6` example, the `text` block follows at index 1, and the final `message_delta` reports `stop_reason` `end_turn`.